Enabling Enterprise Frontier Safeguards (EFS) in a Claude Platform workspace affects all of that workspace's traffic. The beta, which provides Zero Data Retention with customer-owned storage, applies to every request to every model there, including models that don't require data retention. A workspace can't use EFS for some models and skip it for others. To apply EFS to only part of the traffic, use separate workspaces and choose between them by API key or workspace ID.